**Questions from Claude Console users who want to script CMEK setup**

*Is there an API version of the Console's key buttons?*
Yes. For a customer-managed encryption key (CMEK) on Claude Platform, clicking **Add key** in the Claude Console corresponds to creating an external key through the Admin API. Clicking **Verify** corresponds to validating that external key.

*How many requests does the whole job take?*
Three. You create the external key first, validate it second, and attach it to a workspace last. The attachment can't be undone.

*Can I use these calls wherever I run Claude?*
No. Organizations on Claude Enterprise, Claude Platform on AWS, or Claude Models on Google Cloud (Anthropic managed) have separate CMEK setup steps and should follow those.

*Does my organization need anything enabled first?*
It needs three things: CMEK turned on for the organization, the Compliance API on, and Anthropic's approval of the organization for Access Transparency.

*Which credential do the calls need?*
An access token that carries the `org:admin` scope. The requirement covers all three calls.

*I exported my token. Why isn't the SDK using it?*
Check whether an API key is still in your environment. If `ANTHROPIC_AUTH_TOKEN` and `ANTHROPIC_API_KEY` are both set, the SDK sends the API key, and the `ant` CLI does the same. Keep only the token:

```bash
export ANTHROPIC_AUTH_TOKEN="<your-access-token>"
unset ANTHROPIC_API_KEY
```

After that, a Python client created with `anthropic.Anthropic()` and no arguments is what the CMEK calls run on.